**How Claude Desktop on third-party (3P) reaches the web**

Claude Desktop ships with two built-in tools for the internet. Web Search sends a query to a search engine and returns ranked results. Web Fetch retrieves the contents of one specific URL. In Claude Desktop on 3P, each tool depends on a different part of the configuration. Search follows the inference provider. Fetch follows the egress allowlist that the administrator sets, or the organization's own MCP server if Web Fetch is routed through one.

Web Search is a server-side tool: the inference provider executes it, and the desktop app does not. Availability therefore varies by provider. Google Cloud's Agent Platform, Microsoft Foundry (on both of its hosting options), the Anthropic API, Claude Platform on AWS and Claude Models on Google Cloud (Anthropic managed) all offer it. With these providers, Claude Desktop needs no setting of its own, only whatever setup the provider requires.

Amazon Bedrock has no native Web Search. Bedrock deployments use the built-in web search, a bundled `websearch` server added to `managedMcpServers`. Its searches run in the desktop app itself, which is why it works on every inference provider.

A gateway used as the inference provider offers Web Search only if it implements Anthropic's `web_search` server tool, passes the tool through to a provider that does, or runs the search itself. Gateway-side search is set up in the gateway's configuration and uses the backend that the gateway is wired to.

The Claude apps gateway adds one condition. With Google Cloud's Agent Platform, Microsoft Foundry or the Anthropic API as its upstream provider, Web Search works unless a gateway policy holds settings under `code`. A policy of that kind turns Web Search off in the Claude and Code tabs.